Holders of accounts at ProCredit Bank, TBC Bank or Bank of Georgia can ask Claude about those accounts in ordinary language. The condition is that such questions are read-only. For companies in Georgia, this link between Claude and the three banks is supplied by a plugin in the Claude marketplace, Waybill.ge.